**Planning scenario: a second Okta service app needs Claude API access**

An organization already federates one Okta service app, a data pipeline, to the Claude API with Workload Identity Federation (WIF). Its federation rule, the Anthropic resource that says which Okta tokens may be exchanged for a short-lived access token, pins the pipeline's Client ID. Now a summarization job with its own service app on the same authorization server needs access too. Three approaches come up.

**Option A: delete `subject_prefix` from the existing rule.** Both apps would match, and so would every other service app on the server, because they all share one issuer. Any team able to register an app there could then get a federated Anthropic token. This option should be rejected.

**Option B: loosen the existing rule just enough to cover both apps.** Shortening `subject_prefix` or appending a trailing `*` gives up the exact pin, which requires an app's full Client ID with no `*`. It also leaves one rule shared across apps, which is discouraged.

**Option C: create a second rule.** The summarization job gets a federation rule of its own, with `subject_prefix` holding its complete Client ID. The pipeline's rule stays untouched. This follows the recommended practice of one rule for each Okta service app.

Option C is the choice. If either app later needs tighter scoping, the team can add a claim in the **Claims** tab of the Okta authorization server so that it appears in the access token. That app's rule can then match the claim through its `claims` map or through a Common Expression Language (CEL) `condition`.